**Q: Could customer A put customer B's account identifier in `aud_tenant` and get a token for B's data through Claude Managed Agents?**

Not if your authorization server runs the required check. `aud_tenant` holds the identifier, such as `acme-prod`, that you give each account when customers can have several. If you use it with workload authorization grants (beta, available by request), apply three rules to every grant:

- Reject a grant that doesn't include `aud_tenant`.
- Check that the account it identifies belongs to the customer that `iss` identifies. `iss` is the customer issuer, the Anthropic URL for the organization running the agents.
- Issue the access token for that account.

In your scenario, `iss` points to customer A while the account belongs to B, so the second rule fails and no token is issued.